Omar manages Plugins for a media company's Claude Enterprise organization, which has content scanning enabled. He tries to switch members to one stored version and gets HTTP 400, while another version that the scan had flagged with a warning went through without trouble.

Both results follow the rules of the Update Plugin endpoint of the Plugins API, `POST /v1/organizations/plugins/{plugin_id}`. With content scanning on, it refuses a version whose `content_scan.status` is `errored`, and it also refuses one whose `content_scan.assessment` is `fail` or `unknown`. Those refusals are a 400 with the `error_code` `scan_failed`. An assessment of `warn` is accepted, which is why the flagged version was served.

Omar needs to pass a `served_version_id` whose scan did not error and whose assessment is neither `fail` nor `unknown`.